**`.claude/launch.json` in Claude Desktop**

The file `.claude/launch.json` is where the preview server setup is edited for Claude Desktop's Code tab, the setup used when Claude starts a dev server and shows the app in the Browser pane. Claude produces the initial configuration itself, working from the project. Manual editing is called for when the app starts with a custom dev command, in which case the file should be changed to match the project's setup. Configured preview servers aren't available in SSH sessions.